To read the whole text of a document found in a Glean index, a caller needs its ID and a request for content. The request body is:

```json
{"documentSpecs": [{"id": "12345"}], "includeFields": ["DOCUMENT_CONTENT"]}
```

The reply is keyed by that ID, so this jq filter handles both outcomes:

```
.documents["12345"] |
  if .error then "ERROR: \(.error)"
  else .content.fullTextList | join("\n")
  end
```

An error entry yields a line starting with `ERROR:`, while a found document yields its `fullTextList` segments separated by newlines. This is how the enterprise-search skill, part of Anthropic's claude-tag-plugins repository, documents a POST to `${GLEAN_BASE_URL}/rest/api/v1/getdocuments`.